Google Cloud projects are the unit you link for user profiles on Claude Models on Google Cloud (Google managed). Any project that sends user profile IDs, which attribute requests to end customers, is linked to the organization that creates those profiles. Afterward, tell your Anthropic account team which projects you linked. One check comes earlier if you offer zero data retention (ZDR): read how to keep ZDR off a Google Cloud project before linking a project for end customers who aren't eligible.